Every Friday, a network engineer named Anneke copies the list of addresses allowed to reach her company's Claude organization and compares it with last week's copy. A range that was added and then removed between two Fridays never shows up.

The Compliance API activity feed logs the changes themselves. It records changes to an organization's IP restrictions, meaning its IP allowlist, with three activity types: `org_ip_restriction_created`, `org_ip_restriction_updated` and `org_ip_restriction_deleted`. Anneke can request all three from `GET /v1/compliance/activities` using the `activity_types[]` filter:

```
GET /v1/compliance/activities?activity_types[]=org_ip_restriction_created&activity_types[]=org_ip_restriction_updated&activity_types[]=org_ip_restriction_deleted
```

That filter cannot be combined with `exclude_activity_types[]`. Results are paginated, and a page may contain fewer than `limit` activities while `has_more` is `true`, so her script should continue until `has_more` is `false`.